After many rounds of prompt edits, a travel company's rebooking agent passes nearly every test its developers have. The product owner is uneasy: has the agent become better at rebooking, or only better at these particular tests?

Her worry matches one raised in the December 2026 playbook from Anthropic's forward deployed engineering (FDE) team, which notes that repeated changes to prompts and skills can tune an agent to the eval set rather than the task. Its safeguard is a held-out set: a group of eval cases the team does not use for hillclimbing, the iterative process of refining the agent's instructions to improve its benchmark performance. The playbook recommends checking the agent against these cases before each release. Because no edits were made with them in view, they give the product owner a check on whether the gains carry over.